**New MCP group approved. Who handles repos, permissions, email?**

Setting those up is within the scope of the Model Context Protocol (MCP) Infrastructure Working Group. Its charter lists group setup, which means preparing repositories, permissions, email, meetings and other resources for MCP groups. The condition is that the group has been approved, which yours has. The same Working Group covers GitHub administration more broadly: creating and configuring repositories, managing teams and access, and automating common administrative tasks. A new repository for your group and the team permissions on it therefore both sit in its area.